**Our developers get Claude Code through Amazon Bedrock, so I told them they could use Claude in the browser too. Was I wrong?**

Yes, you will need to correct that. An Amazon Bedrock deployment of Claude Code does not include Claude on the web. The same is true of the Anthropic Console, Claude Platform on AWS, Google Cloud's Agent Platform (formerly Vertex AI) and Microsoft Foundry.

Among these Claude Code deployment options, only Claude for Teams and Claude for Enterprise include Claude on the web. With either plan, one subscription gives team members both Claude Code and Claude on the web.